However a user's link to an app ends in Sign in with Claude (beta), Anthropic stays silent toward the app. The user may have unlinked it on claude.ai, or the sign-in connection, which is the record of that lasting link, may have ended by another route, such as an admin selecting **Unlink** in the Claude Console. A refresh token in the app's storage may therefore already have stopped working. Code that refreshes stored tokens needs a branch for the error that such a refresh gets: `invalid_grant`.